Each release of self-hosted Claude Managed Agents brings its own `docker-compose.yml`, and an upgrade replaces the copy you edited. Variable names that you added to the `environment:` list of the `cma-server` service are lost, and so are the credential-file lines that you added to `x-server-mounts`. Make the same edits in the new release's file, and do it before you start the new stack.